At a logistics company on Claude Enterprise, replies from Claude look different from desk to desk: some are chatty, some are stiff, and dispatchers keep re-explaining what the business does. The operations director, who holds the Owner role, wants one consistent baseline. Organization instructions fit this need. Owners and Primary Owners on Team and Enterprise plans use them for communication standards, formatting requirements, compliance guidance, or domain-specific context, and Claude applies them in chat, Claude Cowork, and Claude Code. They work best for behavior that should be the same in every conversation, such as response formatting standards, tone requirements, or organization-wide context. The director should therefore enter the shared tone and a line about the company's work, and leave out guidance that matters to only one dispatcher's task.